**Parent of an MCP client span**

An MCP client span is the OpenTelemetry span that the Claude API emits for a message it sends to an MCP server. For a `tools/call` request, and any message about it such as its cancellation, the parent is the `anthropic.mcp_tool_use` span for that tool use. Other messages follow this table:

| Context | Parent |
| --- | --- |
| Messages API | `anthropic.messages.create` span |
| Managed Agents, during a turn | `anthropic.session.turn` span |
| Managed Agents, while a turn is starting | Parent of that turn's span, if it has one |
| Managed Agents, before the session's first event | `anthropic.sessions.create` span |
| Managed Agents, any other time | None |